**Finished setup for Claude Models on Google Cloud (Anthropic managed), and now all our workspaces, uploaded files and skills seem to be gone. Did setup wipe them?**

They are still in your original organization. First-time setup for Claude Models on Google Cloud (Anthropic managed) creates a brand-new Anthropic organization, distinct from any that your company had before, and that new one is what you're looking at.

Workspaces and Claude Console settings aren't brought across. Files, skills, batches and Managed Agents resources all remain in the old organization, so anything you want on the Google Cloud side has to be created there again. For the same reason, the workspace ID you give the SDK client (it starts with `wrkspc_`) comes from the new organization's Console, under Settings > Workspaces.